**Is there a way to look for jobs on Indeed without leaving Claude?**

Yes. Indeed has a listing in the Claude marketplace on claude.com, at https://claude.com/marketplace/plugins/indeed. The marketplace is where claude.com presents integrations that can be added to Claude, and the Indeed entry is described in one line: "Search for jobs on Indeed". The listing page carries an "Add to Claude" link, which opens in a new tab. So the route is to find Indeed in the Claude marketplace and add the integration to Claude, whose stated purpose is searching for jobs on Indeed.